An external key that stops working, and later works again, has two matching events in the Claude API's beta webhooks. The key is identified by `external_key_id`, an `ekey_...` ID, alongside `organization_id` and a deprecated `id`. A handler should not expect `workspace_id`, since these objects omit it. Failure is `external_key.failed`, defined as `BetaWebhookExternalKeyFailedEventData`, and recovery is `external_key.recovered`, defined as `BetaWebhookExternalKeyRecoveredEventData`.